Where does the AWS region go in the URL when listing Managed Agents sessions on Claude Platform on AWS? It goes in the hostname, and the path contains no region. The host starts with `aws-external-anthropic`, continues with the region, and ends in `api.aws`. Adding the path `/v1/sessions` gives the full URL:

```
https://aws-external-anthropic.$AWS_REGION.api.aws/v1/sessions
```

A GET request to that URL calls List Sessions, the Claude API's beta endpoint for retrieving sessions.